**Stricter tests: `reach` other than `contained`, and `null` scans**

`contained` is the `reach` value in the Claude Enterprise Plugins API for a version that is neither `remote` nor `privileged`. A stricter security job can flag every plugin whose `reach` is anything else. Beyond `remote`, that adds `privileged`, `null` (unclassified), and any value added later. A second optional test flags plugins whose `content_scan` or `content_scan.assessment` is `null`, meaning no completed scan is reported. Where content scanning is off, this second test can flag every plugin.